The message thread helper in Anthropic's SDKs (for example Python `anthropic` 2.2.0 or later) is recommended over filling in the `thread` field directly. A message thread is a Claude Messages API beta that keeps a conversation on the server briefly. The helper attaches the beta header, creates the thread on turn one, omits `system` and `tools` when continuing, and replays the full conversation when a replay is needed. It holds that conversation in memory only. An application whose conversations must survive beyond the process has to save its own copy.